**Letting a Claude calendar agent look before it books**

A user asks what is on Monday, March 30, 2026, and wants a one-hour planning session that avoids conflicts. An agent on `claude-opus-5-6` that only has `create_calendar_event` needs a second capability for reading the schedule. On the Claude API, you supply one by writing another definition with its own `name`, `description`, and `input_schema`. The example here is `list_calendar_events`, whose sole input is a required `date` string in `date` format. It joins the first definition in the `tools` array sent with each request. In this Python snippet, `tools` already holds the creation tool.

```python
tools.append(
    {
        "name": "list_calendar_events",
        "description": "List all calendar events on a given date.",
        "input_schema": {
            "type": "object",
            "properties": {
                "date": {"type": "string", "format": "date"},
            },
            "required": ["date"],
        },
    }
)
```